To find out which options the terminal login of a self-hosted Claude Managed Agents server accepts, a developer can ask the command itself. One option may already be familiar: `-listen`, used as `-listen localhost:0` with Microsoft Entra ID or as `-listen 127.0.0.1:8123` with a redirect URI on that fixed port. The remaining flags of `cma-server-admin login` are listed when the developer adds `-h`, as in `./cma-server-admin login -h`.